**Q: My app code is finished. What's left is caching, shipping the site and routing my AI calls. Does Netlify Skills suggest prompts for that stage?**

It does. The marketplace listing for Netlify Skills, a plugin for Claude Code, includes three example prompts for those jobs:

- "Set up caching headers and CDN purging for my API routes"
- "Deploy my site with the Netlify CLI and set up environment variables"
- "Route AI requests through the Netlify AI Gateway"

Caching, CLI and deployment, and AI Gateway are all among the areas that the plugin's skill references cover. For environment variables, the convention that the plugin emphasizes is `Netlify.env.get()`.